**Editing exercise: tightening five loose sentences about ZDR**

Each draft sentence below overstates or understates legacy zero data retention (Legacy ZDR), the Claude API arrangement under which Anthropic does not store prompts or responses at rest after returning a response. A precise rewrite follows each one.

*Draft:* "Nothing is ever retained."
*Rewrite:* "Prompts and responses are not stored at rest, except where needed to comply with law or combat misuse. Flagged content and legal holds are not covered and fall under retention that applies regardless of arrangement."

*Draft:* "ZDR exists only on Anthropic's own API."
*Rewrite:* "Claude Platform on AWS and Claude Models on Google Cloud (Anthropic managed) share the data retention policy of the first-party Claude API, and ZDR can be requested on both."

*Draft:* "Agent sessions vanish when they finish."
*Rewrite:* "Claude Managed Agents is stateful and is not covered by Legacy ZDR. Its session transcripts remain until the customer deletes them. With self-hosted Claude Managed Agents, the exception, the customer is the one who stores the transcripts."

*Draft:* "Connected tools inherit the arrangement."
*Rewrite:* "Data processed by third-party websites, tools, or other integrations is not covered. Some of them may have similar offerings, so each service's data handling practices need their own review."

*Draft:* "Claude Enterprise has no ZDR at all."
*Rewrite:* "The Claude Teams and Claude Enterprise product interfaces are not ZDR-eligible, with one exception. Claude Code on Claude Enterprise has its own ZDR offering, separate from Legacy ZDR, which only qualified Claude Enterprise accounts can obtain and which Anthropic must enable separately."